The MCP Apps extension has the identifier `io.modelcontextprotocol/ui`. In Model Context Protocol (MCP) revision `2026-07-28`, a client advertises it inside `_meta`, in the `extensions` map under the `io.modelcontextprotocol/clientCapabilities` key. The settings object in this example holds a `mimeTypes` list with the value `text/html;profile=mcp-app`:

```json
{
  "_meta": {
    "io.modelcontextprotocol/clientCapabilities": {
      "extensions": {
        "io.modelcontextprotocol/ui": {
          "mimeTypes": ["text/html;profile=mcp-app"]
        }
      }
    }
  }
}
```